A reviewer at a parking-payments company flags a teammate's headcount script. It passes `limit=10`, the Claude Console organization has far more than ten people, and the reviewer asks for a loop that requests page two and onward.

That loop isn't needed. In the Admin API's Python SDK, iterating over a list call fetches further pages automatically. The `limit` argument controls how many items arrive per page, and the `for` loop continues until every result has been returned.

```python
client = anthropic.Anthropic()

count = 0
for user in client.organization.users.list(limit=10):
    count += 1
print(count)
```

The printed number covers the whole organization. Three other list calls work the same way: `client.organization.invites.list`, `client.organization.workspaces.members.list` and `client.organization.api_keys.list`. In each of them, `limit=10` means pages of ten, not ten results in total.